**Is a response ID all you need to continue a thread?**

*I assumed anyone in our company holding the previous message ID could pick up a Claude message thread. Staging creates it, another service continues it, and we get 404s.*

The sender matters too. With message threads (beta), a continue request from a different organization, workspace, user or service account returns `thread_not_found`. Use the same workspace and the same API key, user or service account for every request of a thread. A thread created with a workspace key (legacy) stays with that key.

On Claude Platform on AWS, sign every request of the thread with credentials for the IAM role or IAM user that created it. The error gives no reason, so consistent credentials are how you rule these causes out.